A developer at a plant nursery wholesaler has a folder of seed catalogs and a helper that already encodes each one into a list of strings called `encoded_pdfs`. They know that Claude can take the whole pile as one submission, but not which Python call does it.

The method belongs to the Message Batches API, which processes many PDFs in one request. In the Python SDK it is `client.messages.batches.create`, called on an `anthropic.Anthropic()` client. Its `requests` argument is a list holding one dictionary per individual request:

```python
import anthropic

client = anthropic.Anthropic()
message_batch = client.messages.batches.create(
    requests=[
        {
            "custom_id": f"catalog-{i}",
            "params": {
                "model": "claude-opus-5-6",
                "max_tokens": 1024,
                "messages": [
                    {
                        "role": "user",
                        "content": [
                            {
                                "type": "document",
                                "source": {
                                    "type": "base64",
                                    "media_type": "application/pdf",
                                    "data": pdf_data,
                                },
                            },
                            {"type": "text", "text": "List the tomato varieties."},
                        ],
                    }
                ],
            },
        }
        for i, pdf_data in enumerate(encoded_pdfs)
    ]
)
```

Processing is asynchronous, so the variety lists are retrieved after the batch ends.